**Looking for the result in the wrong place**

Sam keeps the books for a landscaping business. After delegating a cleanup of the expense spreadsheet, he scrolls through the conversation looking for a table to copy and paste, the way he always has with chatbots.

In Claude Cowork, the finished deliverable is the artifact, meaning the file produced, and not the chat. Claude makes changes to the files on the user's computer. When the work is done, Sam has two ways to see it: he can preview the file in the app, or he can open it from his folder, where it also sits.

His remaining job is to review the spreadsheet as he would review a colleague's work. The file is the thing to inspect, since that is where Claude made its changes.